# Troubleshooting a design Skill in Claude

A Skill packages instructions (a main `SKILL.md` file) and reference files that Claude applies to matching tasks. The entries below use a design Skill stored in a folder named `design-elevation`, as in the Claude Academy example.

**Claude cannot create or use the Skill.**
Check Settings > Capabilities > Skills. Code execution and file creation must be turned on for Claude to have the ability to create and use Skills.

**Claude created the Skill, but new visual outputs look no different.**
Confirm that the entire `design-elevation` folder was added to your skills directory. Once it is there, Claude consults its files whenever you request visual output, and you don't have to spell out design requirements in each request.

**The Skill is installed but isn't applied to a particular request.**
Look at the description at the top of the Skill. Skills use progressive disclosure, meaning that they load in stages: Claude scans this metadata first to decide whether the Skill is relevant, and it loads the full instructions only on a match. Reference files come later still, only when actually needed. Make sure that the description covers the kind of output you are asking for.

**The Skill runs, but results miss the conventions of your field.**
Deepen its vocabulary in that area, and add your quality standards and specific examples to its instructions or framework. This helps Claude understand the desired output more clearly. A person who works in fintech might ask:

> Add techniques for data visualization specifically—chart styling, dashboard layouts, and ways to make numbers more compelling visually. I also work in fintech. Add industry-leading financial design exemplars to the reference library.